Secrets in the MCP Inspector migrate in one direction only, from its secrets file into the OS keychain. Someone who switches to the file store or the in-memory store will not find keychain entries copied over, because neither choice takes anything out of the keychain. To request the move into the keychain explicitly, select the keychain store by environment variable: `MCP_INSPECTOR_SECRET_STORE=keyring`. The non-copying choices are the same variable set to `file` or `memory`.